A solo developer named Theo releases his npm-based MCP server by hand and keeps forgetting the order of the steps. A GitHub Actions file at `.github/workflows/publish-mcp.yml` fixes the order for him. The DNS-authentication version of this MCP Registry workflow (the registry is in preview) starts like this:

```yaml
on:
  push:
    tags: ["v*"]

jobs:
  publish:
    runs-on: ubuntu-latest
    permissions:
      contents: read
    env:
      MCP_PUBLISHER_VERSION: v1.8.1
```

Pushing a tag such as `v1.0.0` starts the job, whose only permission is `contents: read`. The job publishes the npm package first. Next it installs cosign, downloads the pinned `mcp-publisher` release and checks the archive against its Sigstore bundle with `cosign verify-blob`, extracting it only after that check. It then logs in with `mcp-publisher login dns` and runs `./mcp-publisher publish`. When Theo upgrades, he should change `MCP_PUBLISHER_VERSION` deliberately and stay away from the mutable `releases/latest` URL.